**Catalog coverage goal of the MCP Registry**

The MCP Registry Working Group builds and maintains the official MCP Registry, a metadata catalog of publicly available Model Context Protocol (MCP) servers. Among the success criteria in its charter is coverage: the majority of popular, publicly available MCP servers should be published to the registry. The criterion concerns servers that are both popular and public, and it asks for a majority of them. Documentation, onboarding guides and outreach to drive catalog coverage are part of the group's scope.